An engineer without admin rights, a back end with no token issuer, or a marketplace-billed organization will each block a plan to have customers cover Claude costs. Every setup step in the Claude Console calls for an Admin of the Claude organization. Short-lived tokens from the team's own identity provider, used via Workload Identity Federation, are how the back end proves who it is. API usage has to be billed by Anthropic directly, prepaid or invoiced, since cloud marketplace billing isn't eligible. Together these conditions gate app setup for Linked billing, which is in beta on the Claude API.